**Q: Code review question. A teammate tidied our Claude Managed Agents reconnect loop by putting `if (seenEventIds.has(event.id)) continue` at the top. Looks cleaner, so is it safe?**

Reject that change, because it can hang the loop. During a reconnect you read history with `events.list()` and record each ID as seen. If a terminal event was in that history response, the early `continue` skips it when it comes through the live stream, the break conditions never run, and the loop never exits.

Deduplication should gate only your `handle()` call. The terminal checks have to run for already-seen events too. In TypeScript:

```ts
for await (const event of stream) {
  if (!('id' in event)) continue
  if (!seenEventIds.has(event.id)) {
    seenEventIds.add(event.id)
    handle(event)
  }
  if (event.type === 'session.status_terminated') break
  if (event.type === 'session.status_idle' && event.stop_reason.type !== 'requires_action') break
}
```